**Joining on time, address, and client**

*Beyond user identity, what can I match Claude Compliance API events on in Microsoft Sentinel?*

Three `Activity` fields help, in Sentinel as in Splunk, Datadog, Cribl, or a similar SIEM (security information and event management) system:

- `created_at` supports time-window correlation across any source.
- `actor.ip_address` matches network, VPN, and endpoint logs.
- `actor.user_agent` matches endpoint and device inventory, and it identifies the client app that made the request.

Your parser needs a guard for the last two. Some actor types, such as `anthropic_actor` and `scim_directory_sync_actor`, carry neither `actor.ip_address` nor `actor.user_agent`. Read `actor.type`, the discriminator field, before touching them.